Three to five representative queries per Skill is the size of test set that an enterprise should ask of anyone authoring Agent Skills for Claude. Within that small set, the author covers requests that should activate the Skill, requests that should leave it inactive, and edge cases where the right outcome is ambiguous. This collection is the Skill's evaluation suite.